`query`, `ClaudeAgentOptions` and `AgentDefinition` are the names that Python example code for Claude Agent SDK subagents imports from `claude_agent_sdk`. The TypeScript counterpart imports `query` and `type AgentDefinition` from `@anthropic-ai/claude-agent-sdk`. Both versions list `"Agent"`, the tool through which Claude invokes subagents, among the allowed tools.

```python
from claude_agent_sdk import query, ClaudeAgentOptions, AgentDefinition

options = ClaudeAgentOptions(allowed_tools=["Read", "Grep", "Glob", "Agent"])
```

```typescript
import { query, type AgentDefinition } from "@anthropic-ai/claude-agent-sdk";

const options = { allowedTools: ["Read", "Grep", "Glob", "Agent"] };
```